**Questions and Answers on Dates, Numbers and File Names in the Acme Sample**

*What document sets these rules?*
They come from REFERENCE.md in `skills/custom_skills/applying-brand-guidelines`, a custom skill in Anthropic's claude-cookbooks GitHub repository. The file is sample brand guidance for a fictional company, Acme Corporation. Besides file naming, common mistakes and international formats, it has a quick reference card, color codes, document templates, accessibility standards, department rules, a version history and contact details.

*How is a date written?*
The common-mistakes list says to use "Month DD, YYYY", which matches the US format (January 15, 2025). The international guidance adds a UK format, DD Month YYYY (15 January 2025), and the ISO format, YYYY-MM-DD (2025-01-15).

*Which form starts a file name?*
File names open with YYYY-MM-DD, followed by document type, version and status:

```
YYYY-MM-DD_DocumentType_Version_Status.ext
```

One example is `2025-01-15_Proposal_v3_APPROVED.pdf`. The other examples carry the statuses DRAFT and FINAL.

*How many decimal places do numbers get?*
Currency gets 2 and percentages get 1, applied consistently. The currency displays show two decimals: $1,234.56 for USD, €1.234,56 for EUR and £1,234.56 for GBP.

*What else counts as a common mistake?*
Wrong date format and inconsistent decimals are two of seven listed mistakes. The remaining five are visual: choosing a generic blue over Acme Blue #0066CC, stretching the logo rather than preserving its aspect ratio, going beyond the approved palette, mixing font families, and omitting the logo from the first page.